`mail.port` sets which SMTP port a self-hosted Claude Managed Agents server uses, and its default is `587`. Whichever port applies, the Managed Agents server must reach the SMTP server directly, and the SMTP server must offer STARTTLS with a certificate that the Managed Agents server trusts. Setting `465` keeps the server from starting. For a certificate issued by your own certificate authority, add that authority to the server's trust and restart the server.